**Since the code execution run is what's waiting on me, shouldn't my `tool_result` point at the `server_tool_use` block's ID?**

No, it points at the `tool_use` block. In programmatic tool calling on the Claude API (code execution `code_execution_20260120` or later), Claude's script appears as a `server_tool_use` block, and each call the script makes to your tool appears as its own `tool_use` block. The IDs pair up as follows:

- Your `tool_result` sets `tool_use_id` to the programmatic `tool_use` block's `id`, such as `toolu_def456`.
- The final `code_execution_tool_result` block, which the API returns when the script completes, sets `tool_use_id` to the `server_tool_use` block's `id`, such as `srvtoolu_abc123`.

The `srvtoolu_abc123` value also shows up as `tool_id` in the `tool_use` block's `caller`, which tells you which run made the call.